**Q: I've been burned by test suites that pass no matter what the code does. How does the code-modernization plugin show that the tests for a rewritten module would catch a bug?**

Its `modernize-transform` command uses a canary, a deliberate temporary break. Claude is told to alter the new code in one small way that matters, such as changing a rounding mode, shifting a threshold by one, or flipping a comparison. It confirms that at least one test goes red, restores the code, and records the outcome in the transformation notes in this format:

```
Canary: <the change> → <N> tests failed
```

If nothing failed, the tests do not pin the behavior, and Claude must strengthen them before going on.